**Q: Was it Wedia's own CTO who said Claude turns hours of work into seconds? I want to attribute the line properly.**

A: Yes. The speaker is Olivier Grenet, CTO and co-founder of Wedia, a provider of digital asset management (DAM) solutions, and the quote appears in Anthropic's case study on Wedia Group. His exact words were: "Claude lets clients do in seconds what used to take hours. It puts AI power in creatives' and marketers' hands through an intuitive experience they can trust." He continued, "We are just beginning to unlock this incredible toolbox for the future of DAM with Claude."